**Q: The line about going "from data retrieval to strategic insight in seconds" came from a Chronograph executive, didn't it?**

No, it came from Anthropic's side. Nicholas Lin, Head of Product for Financial Services at Anthropic, said it in Anthropic's case study on Chronograph, in connection with Chronograph's MCP (Model Context Protocol) server. He first described the problem: "The private capital industry generates massive amounts of portfolio data, but traditional tools often create friction in accessing insights." He then continued: "By connecting Chronograph's comprehensive portfolio monitoring platform with Claude's interface, we're enabling institutional investors to unlock the full potential of their data—moving from data retrieval to strategic insight in seconds."